**What sample data does the Claude Cookbook Pinecone example search over?**

The February 2024 Python notebook on retrieval-augmented generation with Pinecone uses an Amazon products dataset with over 10,000 product descriptions. It downloads the JSONL file `amazon-products.jsonl`, reads it line by line, skips malformed lines and loads the rest into a pandas DataFrame.

```python
import pandas as pd

!wget https://www-cdn.anthropic.com/48affa556a5af1de657d426bcc1506cdf7e2f68e/amazon-products.jsonl

data = []
with open("amazon-products.jsonl") as file:
    for line in file:
        try:
            data.append(eval(line))  # noqa: S307
        except (SyntaxError, ValueError):
            # Skip malformed lines in the dataset
            pass

df = pd.DataFrame(data)
```

The part that gets embedded, meaning converted to vectors for the Pinecone index, is the `text` column, pulled out with `descriptions = df["text"].tolist()`.